**Q: I'm new to this. What are the moving parts when a backend job talks to Zoom, the way the Zoom plugin for Claude suggests building it?**

There are three layers in the design from the Zoom plugin's guide "Backend Automation with Server-to-Server OAuth" (repository anthropics/knowledge-work-plugins).

The first is your own code, either a cron job that runs on a schedule or a backend service. The second is a token cache kept in Redis, which stores the Server-to-Server OAuth access token. The third is the set of Zoom APIs, called with account-wide access.

In practice, the job or service obtains its token through the Redis cache and then uses that token for its Zoom API calls. The guide's examples ask Zoom for a new token only when the cache holds none.